**Claude Docs and Claude Sheets in the Artifact version download**

A Claude Doc or a Claude Sheet is an Artifact whose `artifact_type` is `claude_docs` or `claude_sheets`. When its version has more than one file, the Claude Compliance API's `GET /v1/compliance/apps/code/artifacts/{artifact_id}/versions/{version_id}` returns `422` with `error.details.error_code` `multi_file_unavailable`, with or without `multi_file_format=zip`. Such a version holds only the web page that displays the Doc or the Sheet. The Doc's text or the Sheet's data comes from a different endpoint:

```
GET /v1/compliance/apps/code/artifacts/{artifact_id}/content?multi_file_format=zip
```